**Opening a file when the cloud session isn't running**

Viewing a file from a cloud session that is not running became simpler on December 1, 2026, because the session could be started as part of opening the file. Two controls in Claude Code on the web could do this as of Claude Code 2.1.334: a file link in the chat, and Open file in the Changes pane.